**I grabbed a token with `az account get-access-token` before lunch and my Claude calls on Microsoft Foundry worked. Now it's `401 Unauthorized`. I thought those tokens lasted all day?**

They usually don't: Microsoft Entra ID access tokens typically expire after 1 hour. When Claude in Microsoft Foundry rejects an Entra-authenticated request with `401 Unauthorized`, confirm that the token is valid and still within its lifetime, and obtain a new one if it isn't. In the Python SDK, you can hand the client a token provider rather than a pasted token:

```python
from anthropic import AnthropicFoundry
from azure.identity import DefaultAzureCredential, get_bearer_token_provider

token_provider = get_bearer_token_provider(
    DefaultAzureCredential(), "https://ai.azure.com/.default"
)

client = AnthropicFoundry(
    resource="example-resource",  # your resource name
    azure_ad_token_provider=token_provider,
)
```